# Code review: a Python summarizer for workspace compliance activities

This Python function formats items from the `data` array of the Claude Compliance API's `GET /v1/compliance/activities` response.

```python
def summarize(a):
    kind = a["type"]
    when = a["created_at"]
    if kind in ("platform_workspace_rate_limit_updated",
                "platform_workspace_rate_limit_deleted"):
        return f'{when} {a["model_group"]} limit is {a["value"]}'
    if kind == "platform_workspace_member_updated":
        return [u["current_value"] for u in a["updates"]]
    if kind == "platform_workspace_created":
        return a["tag_count"]
```

**Optional fields are indexed directly.** On the workspace External Storage, data retention, member and rate limit objects, `actor` and the `workspace_id` string are included, while `type`, `id`, `created_at`, `organization_id` and `organization_uuid` are optional. Read the optional ones with `.get()`.

**The rate limit branch merges two shapes.** The numeric `value`, which is the new limit, belongs to `platform_workspace_rate_limit_updated`, the type recorded when a limit is either created or updated. A `platform_workspace_rate_limit_deleted` activity carries `limiter_type`, `model_group` and `workspace_id` without a `value`. Both types include `limiter_type`, so print it.

**Member updates lose information.** The `updates` array is optional. Each item has a `type` of `workspace_role` or `unspecified`, plus the strings `previous_value` and `current_value`. The activity's `user_id` says which member changed.

**The tag count may be missing.** `tag_count` is optional and nullable. It is the number of tags at creation, and the keys and values of those tags are never recorded.

```python
def summarize(a):
    kind = a.get("type")
    when = a.get("created_at")
    if kind == "platform_workspace_rate_limit_updated":
        return (when, a["limiter_type"], a["model_group"], a["value"])
    if kind == "platform_workspace_rate_limit_deleted":
        return (when, a["limiter_type"], a["model_group"], "deleted")
    if kind == "platform_workspace_member_updated":
        return [(a["user_id"], u["type"], u["previous_value"], u["current_value"])
                for u in a.get("updates", [])]
    if kind == "platform_workspace_created":
        return a.get("tag_count")
```